After a trial of several months, an insurance company decides to stop configuring Claude Desktop from the Enterprise Admin Console. The systems administrator wonders how to take the laptops off it without visiting each desk.

She deploys a managed profile, and there are two kinds to choose from. For MDM or bootstrap delivery, she redeploys the earlier profile with `deploymentMode` set to `3p` and `disableDeploymentModeChooser` set to `true`. For standard Claude Desktop, she deploys a profile of standard Claude Desktop keys with `forceLoginOrgUUID` set to the ID of the organization her users are moving to. Either way, the key that restricts the deployment mode (or `forceLoginOrgUUID` for standard Claude Desktop) must stay in the profile. Without it, on Claude Desktop 2.37337.0 or later, a device returns to the console's configuration at its next launch, unprompted.